Speko, as its Claude marketplace listing describes it, is a voice AI platform: it provides voice agents that make and take phone calls. The listing also says that Speko offers one API spanning three kinds of model, with 73 text-to-speech models, 54 speech-to-text models and 20 speech-to-speech models available through that same interface.